Access to a Zoom meeting's raw data comes after the bot is in the meeting. The Linux transcription bot guide in the partner-built Zoom plugin for Claude watches for `MEETING_STATUS_INMEETING` in the `onMeetingStatusChanged` callback of `IMeetingServiceEvent`. At that point it makes three calls in order, returning early if the permission check fails:

```cpp
auto* record_ctrl = meeting_service->GetMeetingRecordingController();
SDKError can_record = record_ctrl->CanStartRawRecording();
// ...
SDKError err = record_ctrl->StartRawRecording();
```

The last of them, the one that turns on raw data access, is `StartRawRecording()`.